Elicitation in the Model Context Protocol (MCP) lets a server pause in the middle of a tool call to ask the user for input. Form mode sends a simple schema that the client renders as a native form, useful for requesting a missing parameter, confirming a destructive action or disambiguating options. URL mode hands the user to a browser to complete downstream OAuth, take a payment or collect any credential that should never transit the MCP client. As of April 22, 2026, Anthropic said form mode was broadly supported, while URL mode was supported in Claude Code with more clients in progress.